About $180,000 recovered in shipping overcharges, over 21 hours a week saved with Cowork, and a 120-hour task cut to five minutes with Claude Code are results reported by three different customers. Another customer described building dashboards in a day or two that once needed weeks or months, and Chief of Minds reported delivering in hours, at equal quality, what formerly took its team two days. These figures are the customers' own claims, quoted as testimonials on Anthropic's Claude for small business page.